`shs-mem-ws-<session_id>` is the name of the per-session Docker volume in the docker-memory demo of Anthropic's claude-quickstarts repository. It holds `/workspace`, the only directory of a session's container that persists. These volumes are never removed automatically, so the volumes of dead sessions have to be deleted by hand with `docker volume rm`.